Copying old settings back may look like a natural part of recovering Claude for M365 data after a Windows Microsoft 365 update, but the folder that holds them is shared. One database serves the entire browser profile, so the older copy also carries any earlier sign-in plus data belonging to every other address using that profile. For this reason, an IT administrator restoring the earlier store never overwrites the current Local Storage folder with the previous one.